**What to remove from a Python plugin before pinning with a lockfile**

A `Dockerfile`, `setup.py`, `requirements.txt`, `.venv`, or `.python-version` should be deleted from a plugin whose Python server is pinned by `uv.lock` for the Claude plugin directory, along with similar package files. The script must not carry a `# /// script` block. These rules belong to the lockfile form for organizations with Verified status, which also bars URL or path dependencies, the `dynamic` field, and `[tool]` and `[build-system]` tables from `pyproject.toml`.